# Code Review Questions for a Zoom Video SDK for Web App

The rules behind these four questions come from the video-sdk skill of the partner-built Zoom plugin in Anthropic's knowledge-work-plugins repository.

**Is the media stream fetched after the join finishes?** The skill calls getting this wrong the #1 mistake. A call to `client.getMediaStream()` placed ahead of `client.join()` yields an undefined stream.

```javascript
// WRONG - stream will be undefined!
const stream = client.getMediaStream();
await client.join(...);

// CORRECT - get stream after join
await client.join(...);
const stream = client.getMediaStream();
```

**Do the join arguments agree with the token?** In `client.join(topic, signature, userName, password)`, the `signature` is the Video SDK JWT obtained from the server, and the session name given as `topic` must equal the JWT's `tpc` value. The remaining two arguments are the user's display name and an optional session password.

**Does the app listen for `peer-video-state-change`?** The skill labels this listener critical. When `payload.action === 'Start'`, the handler calls `stream.attachVideo(payload.userId, VideoQuality.Video_360P)` and appends the returned element. For any other action, it calls `stream.detachVideo(payload.userId)`. `VideoQuality` is a named import from `@zoom/videosdk`.

**Does any code expect a second `createClient()` call to produce a new client?** It will not produce one. After `import ZoomVideo from '@zoom/videosdk'`, the call `ZoomVideo.createClient()` opens the entry point for the entire SDK, and the client is a singleton, so multiple calls all return the same instance.